**Can't find a `RateLimit` variant to match on `CallError` in my Rust code for Claude. What does the arm look like, and where do the types come from?**

In Anthropic's Rust SDK (beta), a rate limit arrives as an API error. You match the `CallError::Api` variant and add a guard, an `if` condition on the arm, that compares `error.kind()` with `ApiErrorKind::RateLimit`. Both types are imported from the root of the `anthropic` crate.

```rust
use anthropic::{ApiErrorKind, CallError};

match client.messages().create(params).await {
    Ok(message) => println!("{}", message.text()),
    Err(CallError::Api(error)) if error.kind() == ApiErrorKind::RateLimit => {
        eprintln!("Rate limited: {error}");
    }
    Err(error) => return Err(error.into()),
}
```

API errors of other kinds fail the guard and fall through to the last arm. The SDK also retries failed requests on its own.